**A silently failing poller versus a normal long run**

Runs of 8–10+ minutes are normal in Claude Managed Agents, which makes a broken status poller hard to spot: one that errors silently on every iteration looks like "still running" for ten minutes. One cause of such errors is jq, which breaks on the agent's system prompt embedded in session payloads; Python's `json.JSONDecoder(strict=False)` is used instead. The safeguard is a first poll in the foreground, checked to parse, before the loop goes into the background. This guidance to Claude comes from Anthropic's launch-your-agent skill.